**Can I tell afterwards which bids a buyer was looking at, and which suppliers hadn't answered yet? (claude-for-manufacturing)**

Both are on the selection record, the record that the `supplier-quote-request` skill writes when a buyer states a sourcing decision. The required list `compared_bid_refs` names every bid that was on screen when the decision was made. A second required list, `not_responded`, names the suppliers that had no bid at that time, and it is an empty list when every supplier responded. The sample record in the plugin's supplier-bid contract shows three bids compared and nobody outstanding:

```yaml
compared_bid_refs:
  - SRC-2026-10-14-PN-4471-B-BO/VEND-5120/1
  - SRC-2026-10-14-PN-4471-B-BO/VEND-5133/1
  - SRC-2026-10-14-PN-4471-B-BO/VEND-5141/1
not_responded: []
```